**Q: Can I script a cleanup that removes old Cowork scheduled tasks with our Compliance Access Key?**

No. The Compliance API has no endpoint that deletes a scheduled task, and it has none that lists tasks or retrieves one either, so the script would have nothing to enumerate or act on.

What a Claude Enterprise organization can read is the result of running those tasks. The remote session list returns the cloud runs of Cowork scheduled tasks as sessions, and you can retrieve their transcripts with the `read:compliance_user_data` scope. Those session endpoints are read-only, so they can't delete the runs. Most runs of Claude Code cloud scheduled tasks are not in that list.